An open-source maintainer named Ingrid has five security patch files waiting and plans to apply them all on one branch before lunch, guessing at the paths as she goes.

Patches from the Claude Security plugin for Claude Code come with instructions that remove the guessing. Every `F<n>.patch` in the report's `patches/` folder has a note beside it, `F<n>.md`, where `F<n>` is the finding's ID. Ingrid should read the note first, because it has the exact command, such as:

```bash
git -C "$(git rev-parse --show-toplevel)" apply CLAUDE-SECURITY-<timestamp>/patches/F1.patch
```

She runs it from her shell at the root of the repository. The single-branch plan should change too. Each patch belongs in its own pull request, so that it can be reviewed and tested on its own. If `git apply` refuses one of the five patches, the place to look is that patch's note.